**I figured anything Anthropic publishes is automatically fair game for a Claude Tag Bundle, but I got `plugin_not_available`. What did I miss?**

Anthropic as publisher satisfies only the ownership condition of the Claude Tag API (beta, Claude Enterprise organizations only): your organization must own the plugin or Anthropic must publish it, and a member's own plugin never qualifies. Other checks still apply:

- Your organization must not have hidden the Anthropic-published marketplace that the plugin comes from.
- Some plugins from Anthropic's marketplaces need the marketplace added, or the plugin approved, in claude.ai first.
- Content scanning must not be withholding the plugin.

Failing any of these makes Update Bundle Plugins return `400` with `plugin_not_available`. Administrator settings, group installation settings and the skills setting can cause the same error.